**Compliance API keys: display, expiry, rotation and revocation**

Compliance API keys in Claude for Government come in two kinds: organization-level keys from the organization admin portal and tenant-level keys from the tenant admin portal. Both kinds are shown only once, and neither kind ever expires. They are rotated and revoked the same way, and each key is managed on the page where it was created.